`caller` is an optional field on `tool_use` and `server_tool_use` content blocks in the Claude API's beta Messages endpoint (POST `/v1/messages`). It records who invoked the tool. With `type: "direct"`, the invocation came directly from the model. With `type: "code_execution_20250825"`, a server-side tool generated the invocation, and the object carries a `tool_id` matching `^srvtoolu_[a-zA-Z0-9_]+$`. A third form, `type: "code_execution_20260120"`, also carries a `tool_id` string.

```json
{"caller": {"type": "code_execution_20250825", "tool_id": "srvtoolu_01abc"}}
```